`before_id` and `after_id` are the cursor parameters of the Compliance API Activity Feed, `GET /v1/compliance/activities`. For incremental reads, a client pages until `has_more` is `false`, saves `first_id` from that final response, and sends it unchanged as `before_id` on the next run. The feed then returns activities newer than the saved cursor. `after_id` moves the other way, which suits a backfill: the client persists `last_id` and passes that value as `after_id`.